**`IBOCreator::SetBOOption`**

`SetBOOption` is the method on `IBOCreator`, the Creator-role interface of the Zoom Windows Meeting SDK, that applies breakout room settings. Its argument is a `BOOption` struct whose fields the caller fills in beforehand, and its bool return value says whether the call succeeded. The breakout rooms example in the Zoom plugin, part of Anthropic's knowledge-work-plugins repository, returns early if the creator pointer is null and prints OK or FAILED afterward.

```cpp
if (!creator) return;

BOOption option;
option.IsBOTimerEnabled = true;

bool success = creator->SetBOOption(option);
std::cout << "[BO] Configure options: " << (success ? "OK" : "FAILED") << std::endl;
```